**An agent that goes back on pause by itself**

Picture an administrator who lifts a pause, sees the agent become active, and later finds it paused once more with nobody having asked for that. On a self-hosted Claude Managed Agents server, this pattern fits an automatic pause from risk detection, whose next check is able to pause the agent again. Nobody but an administrator can lift this kind of pause. The action that lifts it appears in the server's console under the name **Resume**.